A bootcamp instructor is preparing a lesson on guarding against risky commands in Claude Code. She needs to tell students how to get the tool, and she also has a local copy of it that she wants to try by hand before class.

The tool is hookify, Anthropic's plugin for creating custom hooks from markdown rule files. According to its README, hookify is part of the Claude Code Marketplace and should be auto-discovered when the marketplace is installed. That is the route she gives her students.

For manual testing, the README gives a command that loads the plugin from a directory:

```bash
cc --plugin-dir /path/to/hookify
```

She replaces `/path/to/hookify` with the location of her own copy. The `--plugin-dir` flag points at the hookify folder, which lets her run through the lesson with that copy in advance.